**Q: Where does `async_tools` go, and does it change how my client replies to tool calls in Claude Managed Agents?**

Pass `async_tools` when you create the session. In Claude Managed Agents (beta) it addresses slow tool calls: the agent keeps working and keeps answering messages while those calls run, rather than being held up by them.

On the client side, the rule is to answer each tool call as its event arrives. Suppose the agent requests a lengthy video transcode and then a quick inventory lookup. Your code handles each one when its own event shows up, and meanwhile a user can still send the agent a message and get a reply. Because the option is given at session create, you decide on it each time you start a session.